Claude Fable 5 successfully completed a set of economics problems in Balyasny Asset Management's evaluations that no earlier model tested by the firm had completed, according to Chief AI Officer Charlie Flanagan. The firm first treated the result as a potential evaluation issue. It reran the evaluation, independently checked the task and scoring logic, and reviewed the result with Anthropic before concluding that the improvement was real. Flanagan, speaking in September 2026, called it "a wow moment."